**`agent_id` in the Archive Agent endpoint**

`agent_id` is the single path parameter of Archive Agent, the beta Claude API endpoint that archives a Managed Agents agent. Its type is string, and its value is the unique identifier of the agent to archive. It fills the placeholder in the route:

```
POST /v1/agents/{agent_id}/archive
```

No other path parameter is defined for this endpoint.